Users with Editor or higher already hold the Assistant Cloud MCP User role by default, so they meet one condition for connecting Claude to their Grafana stack. That role is not enough alone: a Grafana Cloud account is also required, and the Grafana Assistant terms and conditions must be accepted by an administrator. These are the requirements that the Claude marketplace gives for the Grafana Cloud plugin.